**I'm writing a parser for the output of `GET /v1/compliance/organizations/{org_uuid}/roles/{role_id}/permissions`. What does a single permission entry look like?**

The example response for that call, the List Compliance Role Permissions endpoint of the Claude Compliance API, shows one entry inside its `data` array. It carries three fields, named `action`, `resource_id` and `resource_type`:

```json
{
  "action": "claude_code",
  "resource_id": "a1b2c3d4-e5f6-4789-a012-3456789abcde",
  "resource_type": "organization"
}
```

In this sample, the `action` is `claude_code` and it is paired with a `resource_type` of `organization`. All three values are strings here. Keep in mind that `claude_code` and `organization` are the values of the one sample entry, so they illustrate the shape of a permission rather than list every value a field might hold.